An AI application or agent becomes more capable, and serves its end-users better, when it can reach an ecosystem of data sources, tools and apps beyond itself. Access to that ecosystem is what an application or agent gains from MCP (Model Context Protocol), the open-source standard for connecting AI applications to external systems.